Effort, the primary control over intelligence, latency and cost on Claude Fable 5, can be turned down while results stay good. At its lower settings the model still performs well and often beats prior models running at `xhigh`, though "often" does not mean in every case. Two signals suggest lowering it: a task that completes but takes longer than necessary, and a preference for a quicker, more interactive working style.